**Linked Billing: Questions Customers Ask Before Linking**

Linked billing is a Claude Platform feature that Anthropic announced in beta on November 17, 2026. It lets a product built on the Claude API charge a customer's usage to the customer's own Claude Platform organization. The answers below address three matters a customer should understand first: eligibility concerns, shared information, and credits.

**Is there anyone who should not link?**
Yes. According to Anthropic, a customer that needs HIPAA coverage, FERPA coverage, or customer-managed key coverage shouldn't link its organization to a product.

**Will the product learn who I am?**
It may. Under the linked billing terms, Anthropic may pass the customer's name, email, and organization name to the linked product. The terms also cover similar information, so those three items are not the complete list.

**Can my promotional credits cover the usage?**
Not in every case. Some promotional credits can't pay for requests that a product bills to a customer through linked billing. A customer holding promotional credits should not assume that those credits will absorb the charges.

**Do these points differ in kind?**
They do. The HIPAA, FERPA, and customer-managed key point is Anthropic's warning against linking at all for customers with those needs. The information-sharing point is part of the terms that govern a link. The credits point concerns how customer-paid requests can be funded once the link exists.